**Can I see which version of a skill someone downloaded?**

*I'm pulling our activity feed from the Claude Compliance API, and a few skill download records don't say which version the person got. Did something drop out?*

Probably nothing dropped out. When you call `GET /v1/compliance/activities`, a member's explicit download of a skill's files appears as a `claude_skill_downloaded` activity. The version they received is in `skill_version`, an optional field typed as string or null. Skills that are unversioned have no version to report, so the field stays unset for them. Write your parser to accept a missing or null `skill_version` on this activity, and identify the skill itself through `skill_id`, which is a required field on the same record.